Enterprise Frontier Safeguards (EFS, in beta) is set up for Claude Platform in the Claude Console. The setup has five parts:

1. Get access.
2. Add cloud resources, meaning storage buckets and encryption keys.
3. Turn on EFS for a workspace.
4. Optionally, set a policy for new workspaces.
5. Check the setup.

Planning comes before all five, because some of the choices can't be undone.